Instructions kept in a subdirectory's `AGENTS.md` reach the model in Claude Code when a file beneath the project root is read. Only directories strictly between the root and that file are searched, matching the engine's walk for a nested `CLAUDE.md`; the search is `$.fs.ancestors` with `below: root`. Each file follows the tool result as `context`, regardless of size, under the framing `Contents of <path>:`, identical byte for byte to the engine's own. The built-in agents-md mod does this in its `Read` hook, in the modes `claude-md-or-agents-md` and `claude-md-and-agents-md`.